**Name the metric, the tool and the format**

Getting the right numbers from analytics dashboards starts with a request that pairs each metric with its tool. A product manager might list weekly active users, signups and retention under Amplitude, then feature adoption, conversion through the onboarding flow and top events under Mixpanel. Adding a line about output, such as a summary for the weekly product update, sets the shape of the result. This is the way to prompt Claude in Chrome, the browser extension for paid plan users, which then handles navigation and extraction.